Orchestrator-subagent and agent teams both have a coordinator dispatching work, and Anthropic's "Multi-agent coordination patterns" separates them by how long workers need to maintain their context. Orchestrator-subagent suits short, focused subtasks with clear outputs, such as code review checks that each return within a single bounded invocation. Agent teams suit subtasks that benefit from sustained, multi-step work, such as a codebase migration. When subagents need to retain state across invocations, Anthropic says agent teams are the better fit.